**Worked example: sizing up a competing app with ASOSpy and Claude**

Suppose an independent developer is planning a habit-tracking app and wants to understand the existing competition before writing any code. The developer has the ASOSpy plugin, a Claude marketplace plugin for App Store and Google Play market intelligence that bundles six research skills and connects Claude to the ASOSpy MCP server. (An MCP server is a Model Context Protocol service through which Claude reaches external data; skills are packaged instructions for specific tasks.)

The work breaks into questions that each match a capability named in ASOSpy's listing.

First, the developer asks Claude to find habit-tracking apps on both stores. Finding apps is the first capability the listing names.

Second, the developer asks how large the leading apps are. The listing says Claude can read installs and revenue estimates, so the answer gives a sense of scale, with the understanding that it rests on estimates.

Third comes visibility. Top charts show which apps rank highly, and keyword research bears on the search terms around the category.

Fourth, the developer asks what people like and dislike about the current options, which is a question for user reviews.

Last, the developer asks about competitors' advertising, which draws on ad data.

Each step uses one item from the list that ASOSpy's listing gives, and that list is described as applying to the App Store and Google Play together.